**How PagerDuty decides whom to notify**

The `pagerduty-api` skill in Anthropic's claude-tag-plugins repository (plugins that connect @claude to SaaS services) includes an endpoint reference for the PagerDuty REST API. Its entries on escalation policies, schedules and on-calls describe three layers that together determine who hears about an incident.

The first layer is the escalation policy, which holds a list called `escalation_rules`. PagerDuty evaluates the rules in order. All `targets` within one rule are notified simultaneously, and if the incident is still unacknowledged once `escalation_delay_in_minutes` has passed, the next rule fires. A target is either a schedule (`schedule_reference`) or a single person (`user_reference`). Policies are created with `POST /escalation_policies` and listed with `GET /escalation_policies`, which accepts `query`, `user_ids[]`, `team_ids[]`, `sort_by` and `include[]` with the values `services`, `teams` or `targets`. One policy is read, changed or removed at `GET/PUT/DELETE /escalation_policies/{id}`.

Schedules form the second layer. `GET /schedules/{id}` returns three views of a rotation: `schedule_layers[]` is the raw rotation configuration, `overrides_subschedule` covers overrides, and `final_schedule` shows what is actually in effect once overrides are applied. The ISO-8601 parameters `since` and `until` scope the rendered entries, and the endpoint also takes `time_zone`.

The third layer is the list of current on-call assignments returned by `GET /oncalls`. Each result carries `user`, `schedule`, `escalation_policy`, `escalation_level`, `start` and `end`. Where a rule targets a user directly, `schedule` may be null, so code that reads these results should allow for that. The list can be narrowed with `user_ids[]`, `escalation_policy_ids[]`, `schedule_ids[]` and `since`/`until`, and the `earliest` parameter returns only the next on-call for each policy.